Forty architecture firms use a floor-plan assistant that calls several Claude models through Claude Platform. After reviewing the client roster, the developer finds that a dozen firms don't qualify for the no-retention arrangement and wonders what should happen to their requests.

The arrangement is zero data retention (ZDR), and the firms are "end customers", the platform's own customers. Anthropic's eligibility check for end customers doesn't cover every model. It applies to certain models only, so the developer first needs to work out which of the assistant's models fall under it. On each covered model, the dozen ineligible firms must be served with standard data retention. A firm counts as eligible when it has a direct agreement with the assistant's vendor and meets Anthropic's eligibility criteria.